A podcast company has a show-notes writer built on the Claude API. Producers say the notes "feel flat", and the developer wants to start improving them right away. Nothing scores the output yet; the only evidence is the producers' impression.

The `/claude-api hillclimb` workflow is the second step here, not the first. Hill-climbing picks up where eval-building leaves off. It assumes that a way to measure the app already exists, and its purpose is to move a number on that fixed eval, a set of test cases with scoring. With no measurement, a round of changes has nothing to be compared against.

The developer therefore builds the eval first, for example from past episodes with a scoring method for the notes. Once that produces a number, hill-climbing can run it, read the failures, change the codebase and run it again.